**How to collect diagnostic details from requests in the Anthropic Python SDK**

When a request misbehaves, it helps to log which request it was, how often it was retried and what came back. The Anthropic Python SDK added the pieces for this across several releases, so check the installed version at each step.

1. **Record the request ID.** Version 0.31.0 (2024-07-10) made the request-id header more accessible. Version 0.40.0 (2024-11-28) put a `._request_id` property on object responses, and version 0.44.0 (2025-01-21) added a `request_id` getter for streaming.
2. **Serialize the response.** The `to_dict` and `to_json` helper methods on models date from version 0.24.0 (2024-04-09). Here `response` is an object response returned by the SDK:

```python
print(response._request_id)  # 0.40.0 or later
print(response.to_json())    # 0.24.0 or later
```

3. **Count the retries.** The raw response class gained `retries_taken` in version 0.33.0 (2024-08-09). Version 0.35.0 (2024-10-04) began sending a retry count header and allowed it to be overridden.
4. **Note which exceptions exist.** More status exceptions were added in version 0.47.0 (2025-02-24). The same release added Claude 3.7 and support for thinking, and allowed passing `NotGiven` for the request body.
5. **Write down the connection settings.** Version 0.22.0 (2024-04-04) raised the default HTTP `max_connections` to 1000 and `max_keepalive_connections` to 100. `DefaultHttpxClient` and `DefaultAsyncHttpxClient` were added in version 0.24.0.

Logging that uses every item in this list needs version 0.47.0 or later.